A headcount widget at a crossword-puzzle publisher claims that nineteen people used Claude Code on Monday. The team has eleven developers. The widget simply counts the records returned by the Claude Code Analytics API, the Admin API endpoint `/v1/organizations/usage_report/claude_code` on the Claude API.

Records aren't people. The API reports data per actor, and an actor is either a user or an API key. One actor can also have several records for the same day, one for each combination of `terminal_type`, `customer_type`, `subscription_type` and `is_remote` values. A developer who worked in both `vscode` and `tmux` appears once for each terminal, and remote and local sessions are separate records too.

To fix the widget, group records by `actor`. A `user_actor` has an `email_address`, and an `api_actor` has an `api_key_name`. Adding up an actor's records gives its daily totals.